An overnight batch of sheet-music commentary crashes, and next morning the operator of the music-education site replays the saved requests. Several return a 400 carrying `resumption_token_unusable`.

Resumable Messages (Claude Platform beta, header `resumption-2026-10-08`) gives three causes for this code in `error.details.error_code`: the resumption token has expired, the request falls outside the token's scope, or the API can't use the token.

Only the scope case is solved by resending. There, the operator sends the request again from inside the token's scope. In the other cases the turn continues without a token: retry an earlier resuming request whose token is still unexpired, start the turn again without its blocks, or prepare the turn and ask Claude to continue with a `user` message.